Kyna Fong, CEO and Co-Founder of the primary care electronic health record company Elation Health, explained the purpose of the company's Clinical Insights feature in Anthropic's customer story. Fong said it was built to tackle the hardest part of chart review in primary care, namely pre-visit prep and in-visit review, "when clinicians need instant clarity on what's changed and why it matters."